Claude Tag works as a shared resource in a Slack channel. Anthropic says that Claude surfaces what matters to the whole channel, not just to the person who asked. Everyone in the channel sees the work that @Claude does, and anyone can build on it, including people who did not make the original request.